The treasurer of a church pantry tops up donated stock at the supermarket each week and suspects she is overpaying. Montgomery County Food Bank's sourcing team noticed the same habit: many of its partner agencies still bought supplemental food from grocery stores at retail margins. The team walked one large agency through Claude in Excel to see what it bought, where, and at what price. It then compared those prices with the at-cost rates that the food bank gets from retail partners. The food bank reported that this agency, the first to buy through it, moved all of its food buying to the food bank and spent 40% less. The 40% figure describes that one agency's food costs, not those of every partner.